"Field Naming Gotchas" collects hard-won one-line rules in the Troubleshooting Guide of Anthropic's warehouse analytics skill template, a set of agent instructions published on June 3, 2026. Its placeholders cover which version of a field to use, which of two similarly named tables to use when they report one metric at different grains (levels of detail), and which of two plausible sources is canonical for the headline metric, with about a dozen more rules indicated.

```markdown
### Field Naming Gotchas
- Use `[field_x_v2]` NOT `[field_x]`
- [Two similarly-named tables report the same metric at different grains — which to use]
- [Which of two plausible sources is canonical for the headline metric]
- [… a dozen more hard-won one-liners …]
```